**Replies and slash commands from `claude agents`**

`claude agents` handled replies differently as of Claude Code 2.1.287, released October 1, 2026: they began arriving as queued messages. Slash commands changed in the same release. One sent while a turn is running was made to run when that turn ends. `/stop` was the exception and was left out of this deferral.